**I'm fairly new to modeling, and a colleague pointed me to the `3-statement-model` command in Anthropic's financial-analysis plugin. I assumed the three parts were a base case, an upside case and a downside case. Is that right?**

No, the number refers to financial statements, not scenarios. The `3-statement-model` command, part of the financial-analysis vertical plugin in Anthropic's Claude for Financial Services repository, populates a model made up of the Income Statement, the Balance Sheet and the Cash Flow Statement. Its instruction to Claude names them directly:

```
Load the `3-statement-model` skill and populate a 3-statement financial model (Income Statement, Balance Sheet, Cash Flow Statement).
```

Those three statements are filled out in a model template that you supply.